Ngozi leaves Claude Code running overnight on a large code migration with nobody watching. One night the job hit a usage limit. The limit was lifted well before its scheduled reset, and she wants the job to pick up on that kind of early change instead of waiting for the reset.

She already uses unattended retry mode, which is controlled by the `CLAUDE_CODE_RETRY_WATCHDOG` environment variable. Claude Code 2.1.305, released on October 20, 2026, added a companion variable:

```
CLAUDE_CODE_RETRY_WATCHDOG_USAGE_LIMIT_RECHECK_MS
```

With it, unattended retry mode notices a usage limit that was lifted before its reset. It serves that mode specifically, so Ngozi sets it together with `CLAUDE_CODE_RETRY_WATCHDOG` on an installation of 2.1.305 or later.